`AuthToken`, `ApiKey` or `ClientOptions.Credentials`, once passed to a client in the Anthropic C# SDK v13 (Claude API version `2026-10-21`), is the credential that gets used. The client reads no credential environment variable and no profile on disk. Profile lookup by name works the same way: `AnthropicCredentials.Resolve(profile: "name")` now returns that profile's credentials when `ANTHROPIC_API_KEY` or `ANTHROPIC_AUTH_TOKEN` is set.

```csharp
// Uses the token even if ANTHROPIC_API_KEY is set
AnthropicClient client = new() { AuthToken = token };
```